A backend developer picks a private repository for his first trial of running Claude Code sessions on a team server. The server has an SSH key for that repository and clones it over SSH every day, so he assumes access is settled.

It isn't. In a Claude Code self-hosted environment (public beta on Team and Enterprise plans), the runner is the process that executes sessions on the organization's host, and it clones the repository's `https://` URL. An SSH key alone is therefore not enough.

For the test session he has two direct choices: a public repository, or one that the host can already clone by its HTTPS URL without being asked for credentials. If he wants the clone to go over SSH, that requires rewriting git URLs.